**Questions and answers: Ctrl+X chords for panes and agent view in Claude Code**

A chord in Claude Code keybindings is a sequence of keystrokes, written with spaces between them. Several defaults start with Ctrl+X.

**Which chords resize a pane that a mod has drawn?**
Ctrl+X Left and Ctrl+X Up both run `pane:grow`. Ctrl+X Right and Ctrl+X Down both run `pane:shrink`. They apply in the `Pane` context, when the pane has keyboard focus.

**Does the arrow direction decide whether width or height changes?**
No, the pane's position decides. A pane beside the transcript gains or loses width, and a pane above the prompt gains or loses height.

**Can I close a pane while typing in one of its fields?**
Yes. Ctrl+X X runs `pane:close`, which applies in `PaneField` as well as `Pane`. `PaneField` is the context for a focused input field or select inside a mod's pane.

**Is there a default key for `pane:next` or `pane:previous`?**
Both are unbound. They show the next or previous open pane and apply in the `Global` context while more than one pane is open. This block in `~/.claude/keybindings.json` gives them chords:

```json
{
  "bindings": [
    {
      "context": "Global",
      "bindings": {
        "ctrl+x n": "pane:next",
        "ctrl+x p": "pane:previous"
      }
    }
  ]
}
```

**Why does Ctrl+X Ctrl+E fail to open the editor in agent view?**
Agent view, opened with `claude agents`, fires bindings on single keystrokes. Its dispatch input has no `Agents` action for the external editor and follows the `Chat` binding for `chat:externalEditor`. The Ctrl+X Ctrl+E chord bound to that action does not open the editor there, and Ctrl+G, the default single keystroke, does.